# Worked example: from invite to developer with the Admin API

A new engineer is joining a Claude Console organization, and an admin handles the onboarding with the Admin API through the Anthropic Python SDK. In the code, `client` holds an admin credential and `INVITE_EMAIL` is the engineer's address.

**Send the invite.**

```python
invite = client.beta.organization.invites.create(email=INVITE_EMAIL, role="user")
print(invite.id, invite.email, invite.role, invite.status)
print(f"expires {invite.expires_at:%Y-%m-%d}")
```

This call sends a real email containing a sign-up link, and it records the role the engineer receives on acceptance. The status prints as `pending`. If the organization accepts invites only to its own email domain, an address on another domain gets a 400.

**Why `user`?** Console organizations accept four roles in an API invite: `user`, `developer`, `billing`, and `claude_code_user`. The `admin` role is absent because it can be granted only in the Console. `user` provides Console and playground access without API keys, which makes it the recommended starting role, with a promotion once the person needs more.

**Promote after acceptance.**

```python
teammate = next(iter(client.beta.organization.users.list(email=INVITE_EMAIL)), None)
if teammate is None:
    print(f"{INVITE_EMAIL} hasn't accepted yet, nothing to promote")
else:
    teammate = client.beta.organization.users.update(teammate.id, role="developer")
    print(f"{teammate.email} is now {teammate.role}")
```

Run right after the invite, this code takes the first branch. The engineer shows up in `users.list()` only after accepting, so until then no user exists to promote or to add to a workspace. The `email` filter narrows the list to this one person. Running the same code after acceptance moves the engineer from `user` to `developer`.